**Get tools in the Jobber plugin**

The Jobber plugin for Claude has seven tools on its Claude marketplace listing whose names start with `get_`. Each is named for one Jobber record type, in the singular: client, invoice, job, property, quote, request, and visit. In the order that the listing gives them, they are:

```
get_client
get_invoice
get_job
get_property
get_quote
get_request
get_visit
```

They form one of four groups among the plugin's 20 listed tools.